To save money, a quiz-writing tool for teachers switched the model that handles refused requests. Since that change, retries carrying the refusal's token return a 400 error, with the new model's name in place of `{model}`:

```text
fallback_credit_token: is not valid for model `{model}`
```

Under fallback credit, a beta feature of the Claude API turned on with `fallback-credit-2026-07-01`, a refusal can include a token that credits cached input on the retry. The token works only with a permitted fallback model. This error means that the retry's model isn't permitted for this particular refusal.

Two fixes are available. The developer can point the retry at one of the permitted fallback models and keep the token. Alternatively, the developer can stay with the chosen model and drop the token, in which case the retry gets no credit.